**One interface for two search systems**

Querying a meaning-based semantic search and an exact-term lexical search in parallel, then combining the results, is easy when both expose the same methods. In Anthropic's Claude with Google Cloud's Vertex AI course they do: each accepts content through `add_document()` and answers queries through `search()`.

```python
store = BM25Index()
for chunk in chunks:
    store.add_document({"content": chunk})
results = store.search("What happened with INC-2023-Q4-011?", 3)
```

The lexical system that matches the semantic system's API is the Python class `BM25Index`.